**CI skips commits from Claude: check the workflow's events**

Missing CI results on a commit that Claude pushed may trace back to the CI workflow's own trigger list. The workflow needs to listen for the events that Claude's pushes generate, for example `push` or `pull_request`. Reviewing those triggers is one of two checks for this symptom in the Claude Code GitHub Action. The other is making sure the action wasn't given the default `GITHUB_TOKEN`, since GitHub starts no workflows for commits made with that token.